**What the SDK message thread helper does not retry**

The SDK message thread helper automates much of a message thread, the beta Messages API feature that stores a conversation server-side. It replays the conversation once on `thread_not_found`, `thread_already_continued` or `thread_continue_in_flight`. A stream that drops partway through a turn is outside that coverage, and no automatic retry follows. The application recovers by calling the helper's send method (`send` in Python and TypeScript, `Send` in Go and C#, `send_message` in Ruby) with no messages, which re-sends the interrupted turn.